Mei's mobile team rebuilds a search index after Claude Code changes a content file. The script takes about 40 seconds, and she gave it a generous time limit. Even so, it dies partway whenever she cuts in with `Ctrl+Enter`.

Her script is a command hook on the `PostToolUse` event, which fires after a tool completes. When `Ctrl+Enter` ends the turn during a tool call and the tool finishes, the hook has 10 seconds. Once they are up, Claude Code kills any command hook still running, whatever its `timeout` says, so raising that value won't help.

The fix is to run the hook with `async: true`, which lets a longer command hook finish. The cost is that an async hook can't block or rewrite the tool result. That suits Mei's indexer, which does neither.